An engineer at a software reseller is drafting a design for an account-review agent. She needs to decide which part reaches the customer database and which part knows what to look for once it gets there.

Anthropic's December 2025 article on skills and MCP servers divides the work in two. MCP (Model Context Protocol) handles connectivity: secure, standardized access to external systems such as GitHub, Salesforce, Notion or a company's own internal APIs. Skills handle expertise: the domain knowledge and workflow logic that turn raw tool access into reliable outcomes.

In her design, an MCP server gives Claude the ability to reach the CRM. The skill holds the judgment: when to query the CRM, what to look for in the results, how to format the output and which edge cases require different handling.